An unverifiable worktree state makes Claude Code ask before it cleans up. At exit from an interactive session, Claude checks the worktree it created with git (a separate working directory on its own branch) for work. When Claude Code can't count the worktree's changes, or can't inspect its submodule checkouts, it doesn't remove the worktree automatically. It prompts you instead, and the prompt names what it couldn't check.